`orgPluginSettings`, the Claude Desktop on 3P key that locks tool permissions on plugin-provided MCP servers, also governs calls that a plugin's own code makes. A tool with no lock in the list can be called by that code without approval. Giving the tool a `permission` of `ask` or `blocked` stops those calls, with one exception: calls to SSH hosts are not stopped. Hooks do not follow this rule, and some of them need `allow`.